**Q: I'm setting up a pattern consistency audit in Claude Cowork and I've connected Figma and GitHub. Do I have to hook up Amplitude too, or can I leave it out?**

You can leave it out, since the Amplitude connector is optional for this audit. The audit is where Claude finds every surface already using a similar design pattern and recommends which one to reuse. With Amplitude connected, Claude can pull engagement and conversion for each of those surfaces, so the reuse recommendation is grounded in data about how each one performed. If your team tracks those metrics in Amplitude and you want them behind the recommendation, add the connector.